CA certificates registered on an MCP tunnel are what Anthropic uses to verify inner TLS to your proxy, the tunnel stack component that maps routes to MCP servers in your network. At least one must be active for the tunnel to work. With none, the tunnel cannot accept connections, and it stays out of the agent MCP server picker in the Claude Console until a certificate is registered. This holds for MCP tunnels on Claude Platform, which are in research preview.